**Which subagent MCP servers load regardless of folder trust**

Some MCP servers declared for a Claude Code subagent load even though you never trusted the agent file's folder. For an inline definition, the file's origin explains it: `~/.claude/agents/`, the `--agents` flag, the SDK `agents` option, or managed settings. For a string entry in `mcpServers`, the reason is that it only names a server you configured already. These are the two cases exempt from the folder trust rule.